**Same key name, different level: where `5.0` seconds has to go**

A value of `5.0` seconds does something or nothing in the Claude API PHP SDK depending on where it is nested. Placed directly in `requestOptions:` as `'timeout'`, it is never enforced by the SDK. Placed in the options of the underlying HTTP client, it takes effect. That HTTP client, a Guzzle instance here, is handed to the SDK under `'transporter'`, next to `'maxRetries'`, which is shown at its default.

```php
use Anthropic\Client;
use GuzzleHttp\Client as GuzzleClient;

$client = new Client(requestOptions: [
    'transporter' => new GuzzleClient(['timeout' => 5.0]),  // seconds
    'maxRetries' => 2,  // the default
]);
```